Real traffic may move to a new workspace once several things are true. Non-sensitive test requests went out with that workspace's ID. A new object appeared under `safeguards-data/slab/` in your organization's bucket folder, and 10 minutes have passed since. **Cases, transcripts**, under **Data retention** on the Claude Console's Workspaces page, names your bucket. A bucket that another workspace already feeds voids the object evidence, and then your Anthropic account team must be asked first. Together these make up the setup check for Enterprise Frontier Safeguards (EFS, beta) on Claude Models on Google Cloud (Anthropic managed).